**Which MCP requests can become tasks**

Implementers of the Model Context Protocol Tasks extension SHOULD design for more request types than the initial list contains, because future revisions may bring tasks (pollable handles for deferred results) to other requests. In SEP-2663, created 2026-04-27, that list of supported methods has exactly one entry: `tools/call`. The proposal reflects the design at acceptance, so the current MCP specification and its changelog are the place to confirm what is supported now.